**Access tokens issued for workload authorization grants**

Access tokens issued in exchange for workload authorization grants, the JWTs signed by a self-hosted Claude Managed Agents deployment, are short-lived bearer tokens. The authorization server issues no refresh tokens in this flow. It gives each access token an audience that only one server accepts: the MCP server named in the `resource` parameter sent with the grant.